**Q: So we asked about having Claude "build us the connector" with the Claude for Manufacturing plugin, and now I'm wondering who actually gets the thing running. Claude? Us?**

Your side deploys it. The plugin's custom-connector skill produces an artifact: an API wrapper, a database view definition, a Zap specification for Zapier, or an export specification. An engineer, a DBA or IT then deploys it. The skill makes that boundary explicit by requiring one sentence in every "build us the connector" reply and in every refusal of write scope: "A Claude skill produces artifacts; it does not stand up or host infrastructure."